**Putting Claude inside your own product**

A developer who wants Claude to become part of a product that they are building, starting with one test request and ending with a production deployment, works with the API, Claude Console, and the Model Context Protocol (MCP). Anthropic presents these together as the route from first call to production, and the name for this offering is Claude Platform. Learning material for it is available on Claude Academy.